**My users complain about the wait before the first response. Does Claude Managed Agents still have to boot a container before Claude says anything?**

No. In Claude Managed Agents, Claude begins reasoning immediately while the environment, the sandbox container where code runs, spins up in parallel. Sessions that never run a tool skip the container entirely. Without this architecture, a container has to be spun up for every session, including those in which the agent only needs to think, and the user feels that setup as a delay.

In Anthropic's testing, the change cut time-to-first-token by roughly 60% in the median case (p50) and by over 90% in the slowest cases (p95).